The product manager at a small recipe-planning startup is getting ready to list a plugin in Anthropic's directory, the catalog of plugins and connectors inside Claude. Her launch list has a line reading "find out which rules we're agreeing to," and her engineer has only been reading the technical checklists.

Two documents govern the listing: the Anthropic Software Directory Terms and the Software Directory Policy. Every listing in the directory is subject to both, whether it is a plugin bundle or an MCP connector. They are published at these addresses:

- Terms: https://support.claude.com/en/articles/13145338-anthropic-software-directory-terms
- Policy: https://support.claude.com/en/articles/13145358-anthropic-software-directory-policy

If the startup also submits its remote MCP server as a connector, that second listing falls under the same Terms and Policy, and it is scanned automatically for policy compliance.